Two Python files, `apps/api.py` and `apps/worker.py`, hold the Claude calls for a food-bank volunteer scheduler. The maintainer wants to move those two to a newer model this week and deal with everything else later.

The `migrate` subcommand of the `claude-api` Agent Skill, bundled with Claude Code, moves a codebase to a newer Claude model. To limit it to part of a project, the maintainer names the scope in the prompt:

```text
/claude-api migrate apps/api.py and apps/worker.py to the latest Claude Opus model
```

A directory works as a scope too:

```text
/claude-api migrate everything under src/ to the latest Claude Opus model
```

When the time comes to upgrade the whole scheduler, the prompt covers the full project:

```text
/claude-api migrate this project to the latest Claude Opus model
```